A developer who runs a contract-drafting tool changed the model in her requests from Claude Sonnet 5.5 to Claude Sonnet 5.6. No errors appeared, but she had never set an effort level and wondered whether the model was still working the way she had tuned it.

The default had changed underneath her. On Claude Platform, a request with no effort level runs at `high` on Claude Sonnet 5.5 and at `medium` on Claude Sonnet 5.6. To stay at `high` on Claude Sonnet 5.6, her code has to set that level explicitly.

Matching the label doesn't reproduce the old behavior exactly, because the same effort level doesn't produce the same amount of thinking on the two models. The step to take is to run her own drafting tasks at several levels on Claude Sonnet 5.6 and choose from those results.